**Exercise with solution: a spending check ahead of a cached Claude API call (TypeScript)**

*Task.* Using the Claude API TypeScript SDK (`@anthropic-ai/sdk`) and `claude-opus-5-6`, write a function that takes a long report, prints the expected input cost, refuses to continue above $0.25, and otherwise requests a summary with automatic prompt caching. Input for this model is priced at $4 per 1M tokens.

*Solution.*

```typescript
import Anthropic from "@anthropic-ai/sdk";

const client = new Anthropic();

async function summarizeWithinBudget(largeDocumentText: string) {
  const countResponse = await client.messages.countTokens({
    model: "claude-opus-5-6",
    messages: [{ role: "user", content: "Summarize the key points" }],
    system: largeDocumentText,
  });

  const estimatedInputCost = countResponse.input_tokens * 0.000004;
  console.log(`Estimated input cost: $${estimatedInputCost.toFixed(4)}`);
  if (estimatedInputCost > 0.25) {
    throw new Error("Over budget");
  }

  return await client.messages.create({
    model: "claude-opus-5-6",
    max_tokens: 16000,
    cache_control: { type: "ephemeral" },
    system: largeDocumentText,
    messages: [{ role: "user", content: "Summarize the key points" }],
  });
}
```

*Step 1, counting.* `client.messages.countTokens` receives `model`, `messages` and `system`, filled with the same values as the real request. Its response holds the count in `input_tokens`.

*Step 2, pricing.* Dividing $4 by one million yields `0.000004` per token. A report that counts at 12,500 tokens prints `$0.0500` and passes the check, while one at 70,000 tokens prints `$0.2800` and is stopped. The $0.25 threshold is this exercise's own choice, and the multiplier must be replaced with the right input price if the model changes.

*Step 3, sending.* The report travels in `system`, and the top-level `cache_control: { type: "ephemeral" }` parameter enables automatic caching, under which the API caches the request's last cacheable block.

*Check your understanding.* The estimate applies the regular input rate to every counted token. The first request is billed at full cost, while later requests pay less for the cached portion, at a cache-read price that varies by model.